**Reading the answer aloud**

Dev likes to sketch on a whiteboard while Claude Code works, so he wrote a script that speaks each finished reply. It opens the conversation's transcript file and takes the last message. Sometimes the newest reply is not there yet.

His script runs as a `Stop` hook, which fires when the main Claude Code agent has finished responding. The file at `transcript_path` isn't guaranteed to include the final message at Stop time on all versions. The hook's input carries a better field: `last_assistant_message` contains the text content of Claude's final response, with no transcript parsing needed.

```bash
#!/bin/bash
INPUT=$(cat)
MESSAGE=$(echo "$INPUT" | jq -r '.last_assistant_message')
```

Dev passes `$MESSAGE` to his speech tool. Any hook that acts on the just-completed turn, including a notification hook, should use this field rather than reading `transcript_path`.